**Q: I came across prompts/canopy/BUILD_PLAN.md in one of Anthropic's GitHub repos. What is it?**

That file belongs to `anthropics/riv2025-long-horizon-coding-agent-demo`, a repository Anthropic built for its AWS re:Invent 2025 demo. The repository is now archived and no longer maintained. It holds an autonomous agent system that builds full-stack applications, and `BUILD_PLAN.md` is the specification for one such application: Canopy, a JIRA-like project management app with issues, sprints, Kanban boards and epics. Among the pages and interfaces the plan describes are a sprint planning view, a roadmap view, a reports dashboard, project settings, global search, user profile settings and a keyboard shortcuts reference.